**An agent's hooks and MCP servers when it runs the whole session**

A site reliability engineer wrote a custom incident-review agent whose definition lists its own automated actions and its own tool servers. When he launched Claude Code directly as that agent, the actions stayed silent and the servers were missing, so he duplicated both elsewhere.

Two Claude Code releases addressed this for main-thread agents, meaning agents started with `--agent` as the session's main agent:

```bash
claude --agent incident-review
```

Both changes concern frontmatter, the settings block at the top of an agent definition. Claude Code 2.1.116 (April 20, 2026) made frontmatter `hooks:` fire in this mode. Claude Code 2.1.117 (April 22, 2026) began loading frontmatter `mcpServers`, the agent's MCP (Model Context Protocol) servers, for these sessions. He needs 2.1.117 to get both, and `claude --version` shows what he has.